Claude Fable 5.2 has a rate limit that belongs to it alone; Claude Fable 5.1 and Claude Fable 5 draw on a different, shared pool. Two features are missing in some or all setups. Priority Tier is not offered for `claude-fable-5-2` at all, and structured outputs cannot be used with it in a CMEK organization.